Three different security problems are addressed by partner listings in the Claude Marketplace. For securing AI agents "from the data layer up," the listed product is Cyera. The software supply chain is the focus of Chainguard, which calls itself "the trusted source for open source, built for engineers and AI agents." Finding, prioritizing and fixing vulnerabilities with Claude-powered agents for security and engineering teams is how the Checkmarx listing describes its product.